`answer_query_base` produces the final answer in the basic pipeline of the Claude Cookbook guide to retrieval augmented generation (RAG), published July 2, 2024. After building a prompt from the question and retrieved context, the Python function sends it as a single user message through `client.messages.create`, using the model `claude-haiku-5-5` and `max_tokens=2500`. It returns the response's text blocks joined together by the `get_text` helper.

```python
def get_text(response):
    return "".join(block.text for block in response.content if block.type == "text")

# inside answer_query_base(query, db)
response = client.messages.create(
    model="claude-haiku-5-5",
    max_tokens=2500,
    messages=[{"role": "user", "content": prompt}],
)
answer = get_text(response)
```